One cent per search, or $10 USD for every 1,000, is what an agent adds to its bill when it searches the web during a Claude Managed Agents session billed by Anthropic. Running in a session brings neither a surcharge nor a discount on that fee, because it is the standard web search price. A cost estimate for a research agent built on Claude Managed Agents needs this line item next to tokens and session runtime. Sessions on Amazon Bedrock are billed by AWS instead.